Will we be able to open the data once it lands in our own Google Cloud Storage bucket? Not when it's Sealed Safety Data: it sits in your cloud account, and your team can't read it. Getting a workspace's data there starts with a check of your Google Cloud organization policies, continues with creating and testing the bucket, and ends with putting the bucket to use in a workspace. The feature is customer-owned storage, part of Enterprise Frontier Safeguards, which is in beta.